Separately run workers add a step to the shutdown before a self-hosted Claude Managed Agents upgrade. "Separately" means outside the Kubernetes sandbox chart or outside the Docker Compose stack. Each session on those workers gets a graceful stop, and you wait until none of the work items remains in the `stopping` state. Address the stop requests to your self-hosted server and never to `api.anthropic.com`.